**`gatewayInternalNetworks`**

`gatewayInternalNetworks` is a Claude Code setting that lets `/login` reach a cloud gateway located on public IPv4 space that your organization uses internally. It is one of the authentication and provider settings. With `Managed` scope, it can go only in the settings the organization deploys and not in user, project, or local files.